**How three Zoom Video SDK report names differ**

The reporting endpoints of the Zoom Video SDK API look alike at first, but their spellings vary in two ways. The inventory in `video-sdk-api.md`, from the rest-api skill of the partner-built Zoom plugin in anthropics/knowledge-work-plugins, shows this in three operations under the Video SDK Reports tag. Each has a path and an operation ID, the name by which the operation is listed.

```
GET /videosdk/report/cloud_recording   vsdkReportCloudRecording
GET /videosdk/report/operationlogs     vsdkReportOperationLogs
GET /videosdk/report/webhook_logs      getWebhookLogs
```

The first line gets the cloud recording usage report. Its path separates the two words with an underscore, and its ID, `vsdkReportCloudRecording`, begins with `vsdkReport`.

The second line gets the operation logs report. Its ID, `vsdkReportOperationLogs`, follows the same prefix pattern, but its path does not follow the underscore pattern. The segment is `operationlogs`, written as one unbroken word, whereas `cloud_recording` and `webhook_logs` both contain an underscore.

The third line gets webhook logs, and here the irregularity is reversed. The path segment `webhook_logs` has an underscore like `cloud_recording`, while the ID `getWebhookLogs` departs from the prefix. It is the single operation in the Video SDK Reports tag whose ID does not start with `vsdkReport`.

The two log endpoints are therefore each an exception in a different place: operation logs in the path, webhook logs in the operation ID. The methods and paths in the inventory are generated from the official Zoom API Hub `paths` object.